**Q: How do I define a subagent inside a Claude Code plugin? What does the file look like?**

An agent is a Markdown file with YAML frontmatter, placed in the plugin's `agents/` directory, where all `.md` files load automatically. The plugin-structure skill in Anthropic's plugin-dev plugin shows frontmatter with a `description` of the agent's role and expertise and a `capabilities` list of specific tasks. Detailed agent instructions come after it:

```markdown
---
description: Agent role and expertise
capabilities:
  - Specific task 1
  - Specific task 2
---

Detailed agent instructions and knowledge...
```

The skill's example directory contains `code-reviewer.md`, `test-generator.md` and `refactorer.md`.